**Forum thread: "My proof-checking job on Claude Opus 5.6 fails in a new way after each fix"**

**Asker:** I send long mathematical proofs to Claude Opus 5.6 through a Claude SDK. The verdict got chopped, with `stop_reason` set to `max_tokens`, although the verdict itself is short.

**Reply:** That limit isn't reserved for the verdict. Thinking, meaning Claude's reasoning, counts against the same `max_tokens` as the answer text, and that stop reason tells you that the pair of them hit the ceiling. Proof checking needs the reasoning, so increase the value. A number chosen to fit just the answer is frequently too low for hard problems.

**Asker:** I made it much bigger. Now the SDK won't send the call at all.

**Reply:** Is the call non-streaming? The SDK can decline a request that might run past 10 minutes without streaming, and a large `max_tokens` can trigger that. The threshold is defined per SDK. Stream it, then let the SDK's helper collect the final message for you.

**Asker:** Streaming works locally, but behind our proxy the connection drops while Claude is still thinking.

**Reply:** That points to a timer in the proxy or the client. You have two options: make the timer start over whenever any stream event arrives, or give it a longer timeout.

**Asker:** Fixed. On one very hard proof, though, thinking consumed the entire `max_tokens` and no verdict came.

**Reply:** Resumable Messages exists for that case. It lets Claude pick up the same reasoning in a further request.